**Q: If I leave off `anthropic-version` on Compliance API requests, Anthropic just falls back to a default, right? My quick test worked without it.**

Only on some endpoints. When a request to the Claude Compliance API has no `anthropic-version` header at all, the result depends on the endpoint: some reject it with a 400 `invalid_request_error`, and the others process it as version `2023-06-01`. Your test happened to hit one of the second group, so it ran as `2023-06-01` without you having chosen that version.

The header is required on every request. Send it each time with an available version, such as `2026-10-21`, and the same code will work on every `/v1/compliance/*` endpoint. A missing header also differs from a blank one: an empty value returns the 400 on all endpoints.